`destructiveHint` belongs to the set of four MCP tool annotations, the hints that a server provides so that clients can understand what a tool does. It is a boolean, it defaults to true, and it indicates that the tool may perform destructive updates. Anthropic's mcp-builder skill, which lists it in its MCP Server Best Practices reference, cautions that annotations are hints rather than security guarantees: a client should not make a security-critical decision based solely on `destructiveHint`.